**Is the batch discount on Claude just paying less for worse answers?**

No. Batch processing on Claude Platform takes 50% off the price, and output quality does not drop. What you give up is speed: the discount is meant for work that can wait as long as 24 hours for its results.

For that reason, batch processing is counted among the free wins, next to prompt caching, token hygiene and a prompt audit, with latency as its caveat. An overnight job that classifies a backlog of records fits well, because nobody is waiting on it. A chat feature where a person expects a reply within seconds does not fit.